A folder of stitched-together CSV files is the current history of Claude usage events at an agricultural equipment maker on Claude Enterprise. Someone downloads a file now and then, a developer merges it by hand, and missed downloads leave gaps. The team now also wants to open the chats behind certain events.

Those files come from the audit log export in claude.ai, which is significantly narrower than the Compliance API. Its lookback window is capped, CSV download is the only output, and it can't reach chat, file, or project content.

For ongoing programmatic use, standardize on the Compliance API. A key with the `read:compliance_activities` scope reads events as JSON from `GET /v1/compliance/activities`, with the `anthropic-version` header set to an available version such as `2026-10-21`. Reading chat content takes a Compliance Access Key carrying the relevant scope.